**Q: Reviewing a setup note that says to ask for the `audiences` of an `auth.issuers` entry. What's that for, and does it apply to us?**

It applies if your authorization server issues two kinds of token: agents' access tokens, given in exchange for workload authorization grants, and the single sign-on tokens of the same self-hosted Claude Managed Agents deployment. In that case, you get the `audiences` of the deployment's `auth.issuers` entry and keep those values out of every agent token.

The reason is that agents' tokens go to MCP servers. If such a token carried one of those audiences, an MCP server could call the deployment's API.